**Is there a log entry when someone adds a CMEK key config to our organization, and how do I know which config it was?**

The Claude Compliance API records it. In the activity feed served by `GET /v1/compliance/activities`, the type `org_external_key_created` (object `OrgExternalKeyCreated`) means that a CMEK external key config was created. Its `external_key_id` field is a string with the tagged ID of that newly created config.

The same record has a `provider` field naming the KMS provider backing the key: `"aws"`, `"azure"`, `"gcp"` or `"unspecified"`. The `org_external_key_updated` and `org_external_key_deleted` activities also carry an `external_key_id`, identifying the config that was updated or deleted.